**`b.Content.Content`: typo or real?**

*I inherited Go code for Claude's code execution tool that ranges over `b.Content.Content`. Looks like a copy-paste slip. Safe to remove one?*

Leave it as it is. In the Anthropic Go SDK, `b.Content` is the result union, and its inner `Content` field lists the generated files, each with a `FileID`. The place to read it depends on the block type. For a `BashCodeExecutionToolResultBlock`, read it inside the `"bash_code_execution_result"` branch. For a `CodeExecutionToolResultBlock`, read it after switching on `b.Content.Type`, so that files from encrypted results are collected too.

```go
case anthropic.BashCodeExecutionToolResultBlock:
    if b.Content.Type == "bash_code_execution_result" {
        for _, output := range b.Content.Content {
            fileIDs = append(fileIDs, output.FileID)
        }
    }
case anthropic.CodeExecutionToolResultBlock:
    switch b.Content.Type {
    // report success, encrypted output or the error here
    }
    for _, output := range b.Content.Content {
        fileIDs = append(fileIDs, output.FileID)
    }
```